Jackson's `@JsonClassDescription`, placed on a tool's input class, supplies the tool description when tools are defined for the beta tool runner in the Claude API's Java SDK. Its companion `@JsonPropertyDescription` goes on every public field and supplies that parameter's description. The tool runner is the SDK helper that runs tools when Claude calls them, and the SDK builds the tool's JSON schema from this annotated class.

```java
import com.fasterxml.jackson.annotation.JsonClassDescription;
import com.fasterxml.jackson.annotation.JsonPropertyDescription;

@JsonClassDescription("Add two numbers together")
static class CalculateSum {
    @JsonPropertyDescription("First number")
    public double a;

    @JsonPropertyDescription("Second number")
    public double b;
}
```